`list_items`, the sample paginated tool in the Python MCP Server Implementation Guide of Anthropic's mcp-builder skill, returns a JSON string with six keys: `total`, `count`, `offset`, `items`, `has_more` and `next_offset`. `has_more` is true when the total exceeds the offset plus the number of items returned. In that case `next_offset` equals that sum, and otherwise it is `None`.

```python
async def list_items(params: ListInput) -> str:
    # Make API request with pagination
    data = await api_request(limit=params.limit, offset=params.offset)

    # Return pagination info
    response = {
        "total": data["total"],
        "count": len(data["items"]),
        "offset": params.offset,
        "items": data["items"],
        "has_more": data["total"] > params.offset + len(data["items"]),
        "next_offset": params.offset + len(data["items"]) if data["total"] > params.offset + len(data["items"]) else None
    }
    return json.dumps(response, indent=2)
```